**What a remote session transcript holds and omits**

Two kinds of content are left out when the Claude Compliance API delivers a remote session's transcript: thinking blocks and images. What does come back is the user's prompts, the assistant's responses, and the tool calls and tool results. Remote sessions here are Cowork sessions running in Anthropic-managed cloud environments. One session's transcript is fetched by its `claude_remote_session_id` through the endpoint called "Retrieve remote session messages":

```
GET /v1/compliance/apps/sessions/remote/{claude_remote_session_id}/messages
```